An in-house lawyer at a furniture maker has just approved a letter pressing a supplier to fix a late delivery. She worries that once the letter exists, the dispute will slip out of her tracking because nobody decided whether it deserves ongoing attention.

The `/demand-draft` skill, part of the litigation-legal plugin in Anthropic's claude-for-legal GitHub repository, raises that question as its last step. After the letter is drafted and the post-send checklist is written, the skill tells Claude to assess materiality, meaning whether the demand is significant enough to track, using a heuristic, or rule of thumb. Claude then offers to create a tracked matter in the plugin's matter log:

```
~/.claude/plugins/config/claude-for-legal/litigation-legal/matters/_log.yaml
```

The plugin's status rollups and deep-dive briefings read from that log. The step is an offer, so she chooses whether the entry gets made.